**Cloud or local: where voice is available in Claude Code**

Whether a Claude Code session is a cloud session or a local session, the user can hold a spoken conversation with Claude in it, since both types are supported. This applies to Claude Code on web and desktop, on the Pro, Max, Ultra, and Team plans that have the beta. The feature covering both session types is voice conversation, started through Talk to Claude.